The step from `medium` to `high` effort on Claude Fable 5.2 raised scores on most of the coding and knowledge-work evaluations that Anthropic tracks. It comes at a price in tokens and time, so drop back to `medium` for any workload where your evals hold steady. By `high`, most of the capability gain has been obtained. Beyond it, at `xhigh` and `max`, improvements are uneven and depend on the task.